Zoom Cobrowse supports two distribution methods, according to the Cobrowse SDK skill in the Zoom plugin, a partner-built Claude plugin kept in Anthropic's knowledge-work-plugins repository on GitHub. One method is a CDN-based integration, which relies on a content delivery network. The other is an npm-based integration, which relies on the npm package ecosystem. The skill states that the method a team uses depends on the architecture of its application.